**Do message threads count as ZDR eligible? And if not, does trying them change things for the other features we use?**

Message Threads, the beta feature of the Claude Messages API that keeps a conversation on the server between requests, is not eligible for ZDR (zero data retention). The ineligibility is limited to the feature itself: using threads has no effect on your use of other ZDR eligible features.

For context on what is kept, the API holds a thread only in memory, encrypted under a server-managed key, and deletes it no more than 1 hour after it was last used. You opt in through the `thread` field on `POST /v1/messages`, together with the `message-threads-2026-08-12` beta header.